**Getting an allowed GitHub account linked to a Claude organization**

Allowing a GitHub account on a Claude Team or Enterprise plan doesn't guarantee that it is connected, and finishing the job falls to a person who owns the account on GitHub. That person can use an Owner connection, open to Owners and Claude Ship admins, or a member connection, which works only once the Claude GitHub App is installed on the account. An allowed account in need of this step is marked **Not linked** on the Git providers page.